Having located the case she needs, a solo practitioner now wants its contents: the list of entries, one particular filing, the basic details, and a copy to keep. The Bloomberg Law plugin for Claude, which lets users retrieve docket details and filing information, includes four retrieval tools that line up with those wants.

```
BLAW__docket_get_entries
BLAW__docket_get_filing
BLAW__docket_get_metadata
BLAW__docket_download_entry
```

Three of these names use the verb get, followed by entries, filing, or metadata. The fourth uses download and applies to an entry. She gains all four by adding the Bloomberg Law plugin from the Claude marketplace, which connects Claude to Bloomberg Law MCP and its federal and state court dockets.